**Are the Files API and Skills API still beta?**

*Coming back to the Claude API after a break. I remember both Files and Skills needing an `anthropic-beta` value. Which ones do I send now?*

Neither needs one now. The Files API and the Skills API are both out of beta, so new code can call them with no beta header. The values you probably remember are `files-api-2025-04-14` for Files and `skills-2025-10-02` for Skills, and they are no longer required.

There is a single exception if you use Managed Agents, which remains in beta. Filtering `files.list` by `scope_id` to see one session's files requires the `managed-agents-2026-04-01` header. That is a Managed Agents header, separate from the old Files one.